# Decision guide: deploy `allowedWorkspaceFolders` during the move to Claude Enterprise, or wait?

`allowedWorkspaceFolders` is a Claude Desktop key that lists permitted folders. When Claude Desktop migrates from a cloud provider to Claude Enterprise, this key, unlike most cloud provider keys, carries over and restricts the folders that migrate. That holds only for a list in the policy or profile itself; one delivered solely by a bootstrap server has no effect in Claude Enterprise until it is copied there.

**Keep the key deployed when** the list covers the folders that hold users' work. The command sandbox in Code sessions then stays on, because it does so only where the policy or profile itself sets the key.

**Keep the key out for now when** users work in folders you won't list, or you can't tell where their work is. While the key is absent, it limits no folders in Claude Enterprise and doesn't turn on the command sandbox in Code sessions. Add it to a computer after that computer's users have finished migrating. Sessions running there then open without unlisted folders, so have users move such work into a listed folder and attach it first.

**If you wait, hold the organization setting too.** A list under **Allow workspace folders** in **Organization settings > Capabilities** can narrow the migration just as the key does. Until every user has finished, avoid selecting **Allow only the folders on the list**, and don't switch the setting off.

**Review plugins separately.** Migrated plugins aren't scanned. Migrated skills and plugins arrive on or off as they were, bringing their hooks and tool permissions.